**Requesting yesterday's tenant usage too early**

A script that runs at 00:30 UTC and asks for yesterday's usage or estimated cost with a tenant usage key is too early, because Claude for Government opens that day for reading at 01:00 UTC. Tenant usage keys are beta keys for the Analytics API. The script can wait until after 01:00 UTC and retry, or shorten the range so that it stops before the day named in the message. The failure is status 400 with the code `day_not_settled`.